# Worked Example: Repairing an Authentication Wait in a Zoom Windows SDK App

Suppose an application calls `authService->SDKAuth(authContext)` and then waits like this:

```cpp
while (!g_authenticated) {
    std::this_thread::sleep_for(std::chrono::seconds(1));
}
```

The Windows message loop guide in the Zoom plugin's Meeting SDK skill (partner-built, in Anthropic's knowledge-work-plugins repository) says this will never work. The Zoom Windows SDK sends callbacks through the Windows message pump, so an application that does not process messages leaves its callbacks queued and undelivered. Swapping the sleep for `cv.wait(...)` on a `std::condition_variable` fails for the same reason, since it also processes no messages.

This wait has to check conditions and needs a timeout, so the guide's recommended non-blocking `PeekMessage()` pattern applies:

```cpp
bool WaitForAuthentication() {
    auto startTime = std::chrono::steady_clock::now();

    while (!g_authenticated && !g_exit) {
        MSG msg;
        while (PeekMessage(&msg, NULL, 0, 0, PM_REMOVE)) {
            TranslateMessage(&msg);
            DispatchMessage(&msg);
        }

        auto elapsed = std::chrono::duration_cast<std::chrono::seconds>(
            std::chrono::steady_clock::now() - startTime).count();
        if (elapsed >= 30) {
            return false; // Timeout
        }

        std::this_thread::sleep_for(std::chrono::milliseconds(100));
    }

    return g_authenticated;
}
```

The inner loop dispatches pending messages, which lets the callback run. The elapsed-time check gives up at 30 seconds, and the 100-millisecond sleep avoids CPU spinning.

Fixing this one wait is not enough for the whole program. The guide also requires message processing after `meetingService->Join(joinParam)`, while the application waits for the in-meeting status, and continuously in the main application loop.